Two values are worth saving each time a person signs in to an app through signing in with Claude (beta): their email address, and whether that sign-in's ID token marked it verified. A later refresh with the `email` scope supplies the account's current address without any verification claim, so the saved record is the reference. If the address is unchanged, handle it as at sign-in. If it has changed, regard the new one as unverified. The claim to record at sign-in is `email_verified`.